Years ago, a delivery driver arranged for her wages to be divided between a checking account and a savings account. She no longer remembers how the money is divided and would like to look it up. Her company uses isolved for HR.

The isolved People Cloud connector for Claude lets employees review their direct deposit splits, meaning the way pay is divided among bank accounts. Since the connector gives employees self-service access to their own HR data inside Claude, she can look at the arrangement herself.

She should not expect to read full account numbers there. According to the connector's listing in the Claude marketplace, account numbers are "always masked" when direct deposit splits are reviewed. The listing also notes that capabilities vary based on the organization's isolved configuration and enabled services.